`NewToolRunnerStreaming` is the constructor for a streaming tool runner in Claude's Go SDK, used in place of `NewToolRunner`. The tool runner is a beta helper that executes tools when Claude calls them. Ranging over `runner.AllStreaming(ctx)` gives one event stream per API call, and both range loops return an `err` to check. Here `calculateSum` is your tool.

```go
runner := client.Beta.Messages.NewToolRunnerStreaming(
	[]anthropic.BetaTool{calculateSum},
	anthropic.BetaToolRunnerParams{
		BetaMessageNewParams: anthropic.BetaMessageNewParams{
			Model:     anthropic.ModelClaudeOpus5_6,
			MaxTokens: 1024,
			Messages: []anthropic.BetaMessageParam{
				anthropic.NewBetaUserMessage(anthropic.NewBetaTextBlock("What is 15 + 27?")),
			},
		},
	},
)

for events, err := range runner.AllStreaming(ctx) {
	if err != nil {
		log.Fatal(err)
	}
	for event, err := range events {
		if err != nil {
			log.Fatal(err)
		}
		fmt.Println(event)
	}
}
```